The analyzing-financial-statements skill accepts financial data in four formats: CSV with financial line items, JSON with structured financial statements, a text description of key financial figures, and Excel files with financial statements. It is a custom skill for Claude in Anthropic's claude-cookbooks repository that calculates financial ratios and metrics for investment analysis, and its SKILL.md lists these options under "Input Format".